**Worked Example: Reorganizing a Kit Account from Claude**

A newsletter writer wants to tidy the tags and old material in a Kit account. The writer uses the Kit MCP, an integration in the Claude marketplace that connects Claude directly to that account. Its listing says a user can ask about audience, subscribers, broadcasts and performance and then act immediately, for instance by tagging subscribers, managing segments, drafting and scheduling broadcasts, or enrolling contacts in sequences. Each step below is matched to tools, the integration's named operations, by what their names indicate.

1. **Ask first.** The writer begins with questions to Claude about subscribers and about how broadcasts have performed.
2. **Set up new tags and fields.** Making several at once fits `bulk_create_tags` and `bulk_create_custom_fields`.
3. **Apply them.** `bulk_tag_subscribers` suits tagging many subscribers, and `bulk_update_subscriber_custom_field_values` suits changing their custom field values.
4. **Retire old tags.** Two separate tools are listed here. `bulk_remove_tags_from_subscribers` is named for taking tags off subscribers, while `bulk_delete_tags` is named for deleting the tags themselves in bulk.
5. **Bring in new readers.** A batch of people fits `bulk_create_subscribers`, and `bulk_add_subscribers_to_forms` covers adding them to forms.
6. **Clear out what is no longer wanted.** The deletion tools include `delete_broadcast` for a broadcast, `delete_custom_field` for a custom field, `delete_sequence` for a sequence and `delete_sequence_email` for a sequence email.

Steps 2 through 5 use eight bulk tools in total. With the account reorganized, the writer can ask Claude to draft and schedule the next broadcast.